**If I bring a Claude Code terminal session into the desktop app, it works on a copy, doesn't it? So retention can't touch my original?**

There is no copy. In Claude Desktop on third-party (3P), a session that you resume in **Code** from Claude Code in the terminal, or import with **Help > Troubleshooting > Import Claude Code CLI Sessions…**, uses the terminal's own transcript in `~/.claude/projects/`.

As a result, when the app deletes that session, it deletes the terminal's transcript too. Some cases are exempt, such as when Claude Code is running the conversation, or when it wrote to the transcript in the last `codeSessionRetentionDays` days. That key sets how long idle Code sessions are kept.